**Claude Code at Rakuten: starting point and direction compared**

Manoj Desai, Manager at Rakuten's AI Empowerment Section, said of Anthropic's coding tool, "Claude Code is not just a tool—it's part of our AI journey." Anthropic's case study of Rakuten describes that journey as a set of shifts under "AI-nization," Rakuten's strategy of weaving AI throughout its business operations. The table sets each point of comparison beside the change that the case study reports or claims.

| Aspect | Point of comparison | Change described by Anthropic |
|---|---|---|
| Work given to Claude Code | Quick tasks | Complex, multi-hour workflows, expected to become routine parts of development |
| Hard technical problems | Complex technical challenges | The challenges become manageable |
| Who contributes | Engineers | Non-engineers can contribute to development |
| Delivery of customer features | Months | Days |

The first row records an expansion that Rakuten was carrying out when the case study was written, so routine multi-hour workflows were an expectation at that point. The other three rows are Anthropic's claims about what the AI-nization approach produces.

Rakuten staff supplied examples for two of the rows. On non-engineers, Yusuke Kaji, General Manager of AI for Business, said that the terminal interface lets colleagues from non-technical roles contribute to coding projects without directly editing code. On complex work, Machine Learning Engineer Kenta Naruse was building an "ambient agent" that breaks complex tasks into 24 parallel Claude Code sessions to update Rakuten's monorepo, a project that would typically take over a month to complete manually.